**Linked billing apps and connector sign-up**

A Linked billing app that is separate from a product's sign-in app doesn't change which OAuth app to pick for sign-up with Claude from a connector (beta). When the product already supports signing in with Claude, the developer opens the app that it uses for that. A new app is needed only when the product lacks that support, and it should be created as a confidential client.